One file is all that a Claude Code plugin skill must have, according to `example-skill`, the reference template in the example-plugin of anthropics/claude-plugins-official. An author building the smallest possible skill creates a subdirectory under `skills/` and puts the main skill definition inside it. Anything else in that subdirectory is optional supporting material. The one mandatory file is SKILL.md, and its path takes this form, where `skill-name` stands for the skill's own name:

```
skills/skill-name/SKILL.md
```